Sam coordinates shift changes for a video-streaming operations team. Incidents stay open for days after everyone stops talking about them, and he wants reminders without an assistant closing anything on its own.

In Phase 2 (Interview), the `oncall-setup` skill in Anthropic's oncall-kit repository asks the team to set two staleness windows. The first is how long an open incident stays quiet before it gets a "looks stale" nudge, with 24 hours suggested. The second is how long before it joins the handoff's zombie list, with 72 hours suggested. Both figures are only suggestions, because under the kit's rule 15 humans set the numbers.

These windows gate what Claude says and never what it changes. Crossing one produces a nudge or a list entry.